**Native install of Claude Code**

The native install is the recommended method for installing Claude Code. It consists of a single command run in a terminal, with one version for macOS, Linux and WSL, one for Windows PowerShell and one for Windows CMD. Once installed this way, Claude Code updates itself automatically in the background, which keeps the user on the latest version without running an upgrade command by hand.